A student teacher follows a plan to the minute and still runs past the bell, because passing out papers and moving into groups took time that the plan never counted. Her mentor asks where those minutes were supposed to come from.

The output contract of the `k12-lesson-plan-creation` skill, included with Claude for Teachers and published in anthropics/k12-teacher-skills, puts them inside the schedule. A lesson is divided into timed phases, and each phase's minutes include the transitions it causes: handing out, regrouping and collecting. The pace must be one that real students of that grade manage. The phases sum to exactly the stated class period, so a period stated as 50 minutes has phases that total 50. Transition time lives inside the phases and is never left as invisible buffer.